Tool results travel further than the sandbox that produced them. When you host both the service and the sandboxes of Claude Managed Agents, a worker runs the agent's shell and file tools on your infrastructure, but the inputs to those tools and their results become part of the conversation. The full conversation up to that point goes out with the next model call, and again with each call after it. Its destination is the inference provider that you configured for self-hosted Claude Managed Agents.